`data_retention_periods` and `content_redaction_enabled` are two rows that the effective organization settings endpoint of Anthropic's Compliance API can return. The first has type `data_retention` and a nested object as its value. For a fixed chat retention window of 90 days, the row looks like this:

```json
{
  "name": "data_retention_periods",
  "type": "data_retention",
  "value": {
    "chat": {
      "type": "fixed",
      "timescale": "day",
      "duration": 90
    }
  }
}
```

The second has type `boolean`, so its value is a flag such as `true`.